**Bedrock model IDs and the runtime URL in `ant`**

A value like `us.anthropic.claude-sonnet-5-6` is a Bedrock model ID, and it is the kind of value `--model` expects when the Claude Platform CLI, `ant`, sends messages through Amazon Bedrock. With Bedrock selected, commands that are not `beta:bedrock:*` commands are routed to the runtime URL for your region. That URL, which serves `ant messages create`, is `https://bedrock-runtime.{region}.amazonaws.com`.